# Troubleshooting: Claude Code plugin commands that won't start

These three Claude Code errors appear before a plugin install begins. In the commands below, `<marketplace>` is the catalog that the plugin is installed from.

## `/plugin isn't available in this environment`

**Cause:** `/plugin` was typed somewhere it can't run. Two examples are non-interactive mode with `claude -p` and the Agent SDK.

**Fix:** Install from the surface you're on. In the VS Code extension, follow the extension's own plugin install steps. With access to a terminal, run `claude` and type `/plugin` in the session, or skip the session and run this in the shell:

```shell
claude plugin install <plugin>@<marketplace>
```

## `The term '/plugin' is not recognized as the name of a cmdlet`

**Cause:** You entered `/plugin ...` at a PowerShell prompt. PowerShell can't run it because `/plugin` is a Claude Code command and not a program.

**Fix:** Either run `claude` and then type `/plugin` at the Claude Code prompt, or run `claude plugin install <plugin>@<marketplace>` directly in PowerShell.

## `claude: command not found`

Windows words this as `'claude' is not recognized as the name of a cmdlet` or `'claude' is not recognized as an internal or external command`.

**Cause:** After you ran `claude plugin install ...`, the shell couldn't find `claude` at all. The plugin command isn't at fault.

**Fix:** Verify your PATH, then retry the plugin command.

The two PowerShell cmdlet errors look alike, so check the quoted name. `'/plugin'` means a session command was typed in the shell, while `'claude'` means the binary wasn't found.